Claude Sonnet 5.5 bills input at $2 and output at $10 per million tokens (MTok). With prompt caching, a 5-minute cache write costs $2.50/MTok, a 1-hour cache write costs $4/MTok, and a cache read costs $0.10/MTok. That read price is 5% of the model's base input price, a ratio that differs on other models. Requests sent through the Batch API are discounted 50% on input and on output alike.